While creating a workspace for an internal contract-summary tool, a developer at a construction firm finds that she can't pick the bucket she just added. She is turning on Enterprise Frontier Safeguards (EFS), which is in beta on Claude Platform and needs a bucket that her company owns.

This customer-owned storage can live on Amazon S3 or on Google Cloud Storage, each with its own setup steps. On either provider, a bucket becomes usable by workspaces only after **Test setup** passes. An unselectable bucket is therefore a reason to go back and confirm that it passed **Test setup**.

If the test passed and the bucket still can't be chosen, the next step is her Anthropic account team. The same contact applies when the Claude Console starts creating the workspace and never finishes.